A file that Claude made while working in a project in Claude Desktop on third-party (3P) survives the cleanup of idle chats and tasks when it was saved in the project's folders. Saved anywhere else, it counts as an output of its chat or task and is removed with that session. The project's files, instructions, and memory, the project itself, and the user's memory all lie outside the reach of automatic deletion.